**TypeScript helpers on Deno**

Chloe builds internal tools with Deno and wants to give an agent an HTML-parsing helper without shipping a dependency manifest beside it.

A Deno script bundled in an Agent Skill's `scripts/` directory is self-contained by default, because its imports name the packages. The `npm:` specifier is for npm packages, and `jsr:` is for Deno-native ones.

```typescript
import * as cheerio from "npm:cheerio@1.0.0";

const html = `<html><body><h1>Welcome</h1><p class="info">This is a test.</p></body></html>`;
const $ = cheerio.load(html);
console.log($("p.info").text());
```

```bash
deno run scripts/extract.ts
```

Versions follow semver: `@1.0.0` means that exact release, and `@^1.0.0` accepts compatible ones. Deno caches dependencies globally, and `--reload` forces a fresh fetch.

Chloe checks one limit before adding more libraries. Packages with native addons (node-gyp) may not work, and those that ship pre-built binaries work best.